An engineer at an online game studio is writing an internal wiki entry on the model behind the studio's defensive security scanner, Claude Mythos 5 (`claude-mythos-5` on the Claude API). So far the entry paraphrases secondhand notes about safety testing, and a reviewer has asked for a direct link to what Anthropic itself published.

Anthropic's system card is the right thing to cite. It is the document that presents safety evaluations and deployment decisions, and for Claude Mythos 5 it is published together with Claude Fable 5 at this address:

```
https://www.anthropic.com/claude-fable-5-mythos-5-system-card
```

The link is on `www.anthropic.com`, not on `platform.claude.com`. Because one card covers both models, the same URL also serves a wiki entry about Claude Fable 5.